**One HIGH/MEDIUM/LOW scale for default and added categories**

HIGH, MEDIUM and LOW are the severity guidelines that apply across the whole security audit, whether a category is built in or was supplied by the organization running the scan. Adding categories of your own leaves those guidelines in force. The rule holds for custom categories passed through `custom-security-scan-instructions` to the Claude Code Security Reviewer Action, the GitHub Action in anthropics/claude-code-security-review.